# How to roll back a plugin with the Python SDK (Claude Enterprise Plugins API)

These steps return members of a Claude Enterprise organization to an earlier build of an organization-owned plugin. They need an Enterprise Admin API key with `read:plugins` for the lookups and `write:plugins` for the change. Claude Console organizations and organizations with HIPAA readiness enabled cannot use this API.

**1. Look at the plugin.** `retrieve` calls `GET /v1/organizations/plugins/{plugin_id}` and returns that one plugin. Note whether it is pinned, because the rollback will pin it, and a pin cannot be removed through the API or in claude.ai. Once pinned, later uploads are stored without being served automatically.

```python
import anthropic

client = anthropic.Anthropic()
plugin_id = "plugin_01Hq3vX8kZcN2mB7pR4tY9wL"

plugin = client.organization.plugins.retrieve(plugin_id)
print(plugin.name, plugin.served_version_id, plugin.served_version_pinned)
```

**2. Find the target version ID.**

```python
for version in client.organization.plugins.versions.list(plugin_id, limit=50):
    print(f"{version.id}: {version.manifest_version}")
```

**3. Serve it.** `update` calls `POST /v1/organizations/plugins/{plugin_id}`.

```python
plugin = client.organization.plugins.update(
    plugin_id,
    served_version_id="pluginver_01Km7tL4pR9xF5sU2zV3jP6q",
)
print(plugin.served_version_id)
```

By the time `update` returns the plugin, members are on the chosen version, `served_version_pinned` is `true`, and the version history has no new entry.

Send `served_version_id` and nothing else. It is required and is the sole field this endpoint updates, so the call cannot also edit a description. A body that leaves it out, sets it to `null`, or carries an extra field gets a `400`. So does the literal `latest` or any value missing the `pluginver_` prefix.

When a fixed build has been uploaded and stored, the same call promotes it: pass the newer version's ID.